Parsers of raw server-sent events from the Claude Messages API cannot assume that everything between `content_block_start` and `content_block_stop` is a delta. During a web search stream from Claude Opus 5.6 in Anthropic's example, an event with no `index` and no `delta` arrived between two `text_delta` events of the first text block, and that block then continued with its closing period. The event was a `ping`, sent as `{"type": "ping"}`.